# Questions and answers: storing IDs from the Claude Tag API

The Claude Tag API (beta, limited to Claude Enterprise organizations) gives channels, workspaces and credentials IDs that an integration may save. A credential belongs to a Claude Tag Bundle.

**A saved workspace ID now returns `404`. What happened?**
The workspace was removed, or it got another ID. The same two explanations hold for a channel.

**How do I get the current ID?**
For a workspace, look through your list of workspaces. For a channel, find it by Slack's own IDs.

**Should my code discard an ID as soon as it sees `404`?**
No. First list your workspaces, unfiltered, with the same key and headers. That call names no resource, so it shows whether an ID is at fault. If it fails too, your saved ID might be valid, and you should keep it and fix that error first.

**What does each result of that call tell me?**
With `200`, the IDs in the failed request need correcting: one in its path, body or query wasn't found or isn't your organization's. The ID of an Enterprise Grid workspace that isn't set up yet returns `404` as well. With `404`, the `anthropic-beta: experimental-claude-tag-2026-10-21` header is missing or the API isn't enabled for your organization. Any other status is its own error, to be fixed first.

**Does `404` on a credential ID prove that someone deleted it?**
It doesn't. Replacing a credential's secret in claude.ai gives the credential another ID.

**How do I find the credential again?**
List the Bundle's credentials and look for one whose name and hosts match the credential you saved.